**`block.type` and `block.content.type` in file ID extraction**

`block.type` and `block.content.type` are the two values that Python code tests before reading the ID of a file generated by an Agent Skill. The first must equal `bash_code_execution_tool_result` and the second `bash_code_execution_result`. After both pass, the code loops over `block.content.content` and reads `file_id`. Here `response` is the Claude Messages API response:

```python
for block in response.content:
    if block.type == "bash_code_execution_tool_result":
        if block.content.type == "bash_code_execution_result":
            for output in block.content.content:
                file_id = output.file_id
```

These are the result types that current code execution tool versions return.